The managed-settings poll is how connected Claude Code clients pick up policy edits from a Claude apps gateway. After an admin changes the contents of a policy in the `managed` block of `gateway.yaml` and redeploys, each client receives the update at its next poll, which comes within an hour. Some changes are an exception and take effect only when Claude Code is next launched. Claude Desktop is not covered by this timing and follows a schedule of its own.